# Design note: kernel settings beside the runner egress rule

**Scope.** This note covers Linux VMs that run a self-hosted Claude Code runner directly, behind the self-hosted Agent Proxy (public beta). The runner egress rule is an nftables ruleset that allows the runner's user to reach the proxy's address on its port, with no DNS. Three kernel settings accompany that ruleset on the same VM.

**Blocked modules.** The `smc` and `rxrpc` kernel modules must not load. A modprobe file maps the installation of each one to `/bin/false`:

```bash
printf 'install smc /bin/false\ninstall rxrpc /bin/false\n' | sudo tee /etc/modprobe.d/claude-runner.conf
```

**Multipath TCP.** This feature is switched off through a sysctl file:

```bash
echo 'net.mptcp.enabled = 0' | sudo tee /etc/sysctl.d/99-claude-runner-egress.conf
```

**Kernel DNS lookups.** The kernel can look up host names on its own, and those lookups are turned off as well:

```bash
echo 'create dns_resolver * * /bin/false' | sudo install -D -m 644 /dev/stdin /etc/request-key.d/dns_resolver.conf
```

This third setting has a side effect to plan for. SMB DFS links and NFS referrals stop resolving host names once it is in place.

**Timing.** Writing the three files isn't the last step. Either build them into the VM image, or reboot the VM after writing them and before you start the runner.

**Verification.** The egress check script, which tests a runner's network restrictions, confirms that these kernel settings are in place.

| Setting | File |
| :- | :- |
| `smc` and `rxrpc` blocked | `/etc/modprobe.d/claude-runner.conf` |
| Multipath TCP off | `/etc/sysctl.d/99-claude-runner-egress.conf` |
| Kernel DNS lookups off | `/etc/request-key.d/dns_resolver.conf` |